**Preflight checklist: before your first effective-settings call**

A reviewer without administrator Console access can still confirm that an organization's controls match a documented baseline. The Claude Compliance API's effective organization settings endpoint supports attesting to retention windows, content redaction, single sign-on enforcement, the IP allowlist, and session-duration controls. Work through these checks first.

- **Key and scope.** You need a Compliance Access Key carrying `read:compliance_org_data`. Without that scope the call ends in 403 Forbidden.
- **Target.** Pick one of the organizations linked under your parent. Passing the parent organization does not work, since it is not a valid target.
- **Enablement.** Access to this endpoint is switched on per parent organization, independently of the rest of the Compliance API. Other Compliance API calls succeeding does not prove that this one is available.
- **Headers.** Send the key in `x-api-key` along with `anthropic-version: 2026-10-21`.

With those in place, issue the GET request, substituting your linked organization's UUID:

```bash
curl --fail-with-body -sS \
  "https://api.anthropic.com/v1/compliance/organizations/91012d09-e48b-438e-a489-1bebfd8fa6f9/settings" \
  -H "x-api-key: $ANTHROPIC_COMPLIANCE_ACCESS_KEY" \
  -H "anthropic-version: 2026-10-21"
```

Decide ahead of time how you will treat 404 Not Found. Four situations produce the identical response: the organization is unknown, the ID is not a valid UUID, the organization sits outside your parent's tree, or your parent organization has no access to the endpoint. The status code will not say which one applies, and it does not reveal whether the organization exists. Should every request come back 404, contact your Anthropic representative.